A low conversion rate calls for work on the offer, the call to action (CTA), form length, trust signals and page layout, which are the levers of the funnel's Conversion stage. A high bounce rate or low time on page signals trouble one stage earlier, at Consideration, where the fixes lie in landing page content, page speed, content relevance and user experience (UX). This mapping from symptom to lever is given by the performance-report skill in Anthropic's Marketing plugin.